**Review caught a mismatch in our tunnel's stored ID**

*During a post-install review I noticed that the ID saved by setup for our MCP tunnel (Claude Enterprise) isn't the one we intended. Same question if it had been the domain: what's the proper remedy?*

Correct the value that setup stored. Both cases, a wrong domain and a wrong ID, have that same remedy for a Claude Enterprise MCP tunnel, and Anthropic documents it under the title "Wrong domain or ID."

Keep it apart from the general setup repairs, which are running setup again and revoking a certificate authority that's unused. Those are treated as a separate topic. When the defect is specifically a bad domain or ID that setup saved, look for the procedure that corrects the stored value.